Noor runs the platform team at an online retailer. Many developers there use a popular Claude Code plugin, and her team has checked a copy of it and placed that copy in the company's own marketplace. She wants everyone on the checked copy without asking them to redo their setup. The `pluginRedirects` managed setting in Claude Code, which shipped the week of December 14–18, 2026, lets admins move people from a plugin to a vetted copy in a marketplace that their organization manages. The move keeps the plugin's enabled state and its non-secret options. A developer who had the plugin switched on still has it on afterward, with the same non-secret options. Noor notes that only non-secret options are described as kept.